The finance lead at a wine-club newsletter service asks for a cost model of the tasting notes generated with Claude Opus 4.5. Every request repeats a long style guide, and the work can wait until morning.

Prices are quoted per million tokens (MTok):

| Item | Price |
| :-- | :-- |
| Input | $5 |
| Output | $25 |
| 5-minute cache write | $6.25 |
| 1-hour cache write | $10 |
| Cache read | $0.50 |

Prompt caching suits the repeated style guide: writing it to the cache costs more than plain input, but each read costs $0.50 instead of $5. That read rate is specific to this model, as cache read pricing varies across Claude models. For the overnight run, the Batch API halves both input and output prices. Claude Opus 4.5 is deprecated and retires January 22, 2027; Claude Opus 5.6 is the recommended replacement.